**Q: My Claude Code mod hooks `http.fetch`, and for model requests `value.text` always comes back empty. Is that a bug?**

It's expected. For Claude Code's own requests, which carry a `next.origin` of `{ plugin: 'engine', tier: 'core' }`, Claude Code reads the response body itself. The `value` that `next(e)` resolves to therefore has `value.isStreaming` set to `true`, and `value.text` is empty. The parts your hook can inspect are `value.status` and `value.headers`, so read those instead.

If you want to answer the request with `text` of your own, return a `value` that leaves out `isStreaming`.

This applies to Claude Code v2.1.321 or later. In sessions that load the built-in guard, your hook receives these events only if the mod counts as your organization's.